Federation issuer setup for Idira Secure Workload Access changes in two situations when you use Workload Identity Federation with the Claude API. One concerns reachability: `discovery` mode needs a public issuer, so if Anthropic can't reach yours, supply the public keys through another JWKS source mode. The other concerns count: each trust domain has its own issuer URL and signing keys, so register a separate federation issuer for every trust domain you have.